**My agent delegates document work to subagents. If the Messages API can't accept one of the files, does it matter which thread hit the problem?**

Yes. In Claude Managed Agents (beta) sessions with async tools, the outcome depends on the thread. The failure is an `exhausted` error (a `session.error` whose `retry_status` type is `exhausted`) that occurs because the Messages API can't accept an image, a document, a URL, or a file.

On a subagent's thread, this error isn't a stop: the server ends that thread's scripts and closes their calls, marking each result with `is_error` set to `true`. On the primary thread, an error about an image, a document, a URL, or a file is a stop instead.